**Where `nullable` is accepted and where it is refused**

`nullable` is not part of JSON Schema, yet the Claude API's OpenAI SDK compatibility layer makes an exception for it in `response_format` schemas. Placement decides the outcome.

- Accepted on: strings, numbers, booleans, arrays, and enums.
- A 400 error when: it is on an object, it sits next to `anyOf`, `allOf`, or `$ref`, or it appears inside `allOf`.

The `response_format` that carries the schema must be `json_schema` with `strict: true`, the only form this layer accepts.